Placeholder text in an example template is the wording written between the tags of a sample output given to Claude. It can state how long each field should be and in what style. In the fields below, taken from a competitor analysis template, the placeholders ask for a 50-word overview, bulleted strengths and a 30-word strategy.

```xml
<overview>A 50-word summary.</overview>
<strengths>- Bullet points</strengths>
<strategy>A 30-word strategic response.</strategy>
```